A check produces a result, while an attestation only reports what a person says about a security control. That difference decides where the value goes when you convert attestation activities (type `org_security_control_attestation_updated`) from the Anthropic Compliance API into Open Cybersecurity Schema Framework (OCSF) 1.6.0 events. Translating the activity's `status` into pass or fail is wrong, and so is writing it to `status_id`. Leave the value exactly as received and store it in `entity.data.status`.